After a film festival's coordinator deleted a screening-planner session, the "Book this cinema?" dialog stayed on her screen and a slow seat-count function kept grinding in the background.

The Claude Managed Agents reference custom tool loop for Python (beta namespace, Python 3.11+, `anthropic` 2.19.0+) cleans these up through `calls`, its dictionary of pending tool-use events:

```python
case "session.status_idle":
    done = event.stop_reason.type != "requires_action"
    if done:
        calls.clear()
case "session.status_terminated" | "session.deleted":
    calls.clear()
```

Clearing does not cancel anything by itself. The task update that follows computes `steps`, the work still wanted, from `calls` and cancels each asyncio task that has no match:

```python
for key in tasks.keys() - steps.keys():
    tasks.pop(key).cancel()
```

With `calls` empty, open approval prompts and running tools all go. This happens on termination, on deletion, and when a turn ends with any stop reason other than `requires_action`.